Halfway through registering Claude for Government in his agency's identity provider with SAML, Victor hits fields he can't fill. He has pasted the return URL and the entity ID, yet the provider wants more. A colleague also asked him for a metadata link that he can't see anywhere.

On the Identity and access page, the SAML setup includes **More values your IdP may ask for**, where IdP means identity provider. It lists the remaining details that some providers request beyond **Redirect URI / ACS URL** and **SP Entity ID / Audience**.

The link is missing because of sequence. The **SP metadata URL** shows up alongside these values after the SAML connection has been saved. Victor should remember that saving takes effect immediately for everyone, and use **Test sign-in** afterward.